A museum has thousands of archive photos whose captions need rewriting, with no deadline. The developer plans to queue the work as Claude Managed Agents sessions and pencils in the lower price normally given for work that can wait.

That lower price is the Batch API discount, a Messages API pricing modifier, and it does not apply to Claude Managed Agents sessions. Sessions are stateful and interactive, and there is no batch mode for them. However patient the museum is, each session is billed at standard model token rates plus $0.08 USD per session-hour of runtime.

The developer has two honest estimates to compare. Captions that can be rewritten without an interactive session fit the Batch API, which is intended for non-time-sensitive tasks and whose discount can be combined with prompt caching. Work that stays on Claude Managed Agents must be priced without the batch discount.